**Telling text from images, audio and resources in an MCP tool result**

A client reading a `tools/call` result may meet plain text, an image, audio, a link to a resource, or an embedded resource. Some of it may be unusable by the client's model, since models differ in which kinds they accept, and the client may have to deal with the unsupported pieces itself. The Model Context Protocol (MCP, version 2026-07-28) marks each object in the `content` array with a `type` field. Its value is, in the same order, `text`, `image`, `audio`, `resource_link` or `resource`.